**Worked example: the end of a lead-triage session**

An owner using Anthropic's Small Business plugin types "prioritize my leads." That request triggers the lead-triage skill, which directs Claude to score and rank the owner's inbound HubSpot leads. This example follows what the skill's instructions require once the ranked list is on screen.

1. Claude asks, "Draft follow-ups for any of these?" The owner picks two leads. Claude writes the two emails and shows them. It does not send them, because the skill's approval gate is draft only: sending is done by the owner, from the owner's inbox.

2. Claude asks, "Propose call slots for any of these?" and suggests times for the chosen leads. Nothing goes on the calendar at this point. The skill bars Claude from creating calendar events until the user approves them.

3. Suppose the owner has already declined, earlier in the session, an offer to "update the CRM" (`crm-autopilot`). That refusal shapes the closing message.

4. Claude closes with a single line on what the triage produced, for instance a ranked list, two drafts and proposed slots. Next comes the most relevant next step with its trigger phrase. Usually that is "call list" (`/call-list`), which adds calendar blocks around the ranking.

5. The skill permits up to two more suggestions when they fit: "write this outreach" (`outreach-composer`) and "update the CRM" (`crm-autopilot`). Here Claude may mention the first if it fits and must omit the second, since the skill says never to re-offer something the owner declined this session. Whatever the session held, the closing offer never lists more than three next steps.